Before each call to Claude, a screenwriting-feedback app scrambles character names with a home-made cipher, because the founder likes holding the keys to the company's data. The scrambling is tedious to maintain, and Claude Platform has a direct way to meet the goal: a customer-managed key (CMEK). The organization creates the key in its own key management service, which can be AWS KMS, Google Cloud KMS, or Azure Key Vault, and Anthropic encrypts the organization's data using that key. The founder would register the key with Anthropic and then attach it in the Claude Console to each workspace that uses it. Access comes through Enterprise Frontier Safeguards (EFS, in beta) or Enterprise Data Controls. Within about an hour of the key being disabled, Anthropic can no longer decrypt what it protects. One warning applies first: attaching a key is permanent.